A video frame can be handed to the Zoom Video SDK for Windows as one buffer or as three separate Y, U and V buffers. Whichever form is chosen, the call also needs the width, height, frame length and rotation, all as `int`, and it reports its outcome as a `ZoomVideoSDKErrors` code. The two forms are overloads of `sendVideoFrame` on `IZoomVideoSDKVideoSender`, as the partner-built Zoom plugin in anthropics/knowledge-work-plugins documents.

```cpp
// sender is an IZoomVideoSDKVideoSender*
sender->sendVideoFrame(frameBuffer, width, height, frameLength, rotation);
sender->sendVideoFrame(yBuffer, uBuffer, vBuffer, width, height, frameLength, rotation);
```